An HR director is letting several older staff members go at once and asks Claude a quick question: how many days do they get to think over the agreement? Under the termination-review skill in the employment-legal plugin (Anthropic's claude-for-legal repository), Claude is instructed not to state that day count from memory. According to the skill, the consideration period under OWBPA, the federal law that sets release requirements for employees 40 or over, differs between an individual termination, a group RIF (reduction in force) and a group exit incentive. The rule also depends on the employee's age and the number of employees affected. Claude is therefore told to research the currently operative rule for the director's specific situation, research any state-law analogs or parallel release requirements, cite primary sources, and verify currency.